Once operating, investing and financing activities have been reported, a cash flow statement still has to arrive at the closing cash figure. One reference layout does so by showing the effect of exchange rate changes on cash, then the net increase (decrease) in cash and cash equivalents, and finally the cash and cash equivalents balances at the beginning and end of the period. It is the indirect-method format in the `financial-statements` skill, which Anthropic includes in the finance plugin of its knowledge-work-plugins GitHub repository.